**Getting a repository or files into a self-hosted Managed Agents sandbox**

An agent that needs a codebase or input files inside a container you operate depends on your orchestrator to put them there. With a `self_hosted` environment in Claude Managed Agents (beta), the orchestrator clones or downloads the content ahead of dispatch. It learns what to retrieve from pointers you supply at session creation with `sessions.create(metadata={...})`. Anthropic's own mounting of `file` and `github_repository` resources applies only to `cloud` environments.